Labeling effort arrives twice with a traditional machine learning classifier. First comes the massive labeled dataset required to build it, and then comes the laborious, data-intensive work of changing the approach after it is established. A support team that wants to route tickets without either burden can start from only a few dozen labeled tickets, then add a class or rewrite a definition with no extensive relabeling. Claude's pre-trained model makes the small start workable, and Claude's easy adaptation covers the later changes.